`failureCode: "install_records_unreadable"` appears in the result line of three Claude Code shell commands when they run with `--json`: `claude plugin install`, `claude plugin uninstall`, and `claude plugin update`. It signals that `installed_plugins.json` holds a plugin install record which the running version of Claude Code cannot read. The result line also has a `message` field, which carries the same text that the command gives for the unreadable record without `--json`.